Two people at the same logistics firm disagree about how much checking is enough. Marta built a helper that four dispatchers will use, and Tom is preparing one for thousands of staff at a large client. Marta thinks Tom is overdoing it; Tom thinks Marta is cutting corners.

Anthropic's Complete Guide to Building Skills for Claude suggests both may be right. It advises matching the testing approach to a skill's quality requirements and to its visibility, since a skill used internally by a small team has different testing needs than one deployed to thousands of enterprise users. The guide offers three options to choose from: manual testing in Claude.ai, scripted testing in Claude Code, and programmatic testing via the skills API. Marta picks manual queries for her dispatchers, while Tom builds an evaluation suite that runs against a defined test set.